A founder feeds in a rebrand deck and a year of call transcripts, and he suspects they disagree about how formal the company should sound. His worry is that an AI will paper over the conflict and hand him a confident document.

The `/brand-voice:generate-guidelines` command in Tribe AI's Brand Voice plugin for Claude Cowork is written to show uncertainty. It tells Claude to assign a confidence score to each section of the guidelines. For any ambiguity, Claude surfaces open questions together with agent recommendations, so each unresolved point arrives with a suggested answer the founder can accept or reject. Claude then presents the key findings and offers next steps. The founder can see which sections rest on firm ground and which need his decision.